Trying every known public key against every signature until one passes is how a ticketing platform's home-made verifier works today. It also aborts whenever a signature matches nothing it holds.

Neither behavior is needed for checkpoints, the signed statements of the Access Transparency transparency log (beta, Claude Platform Compliance API). Each signature line ends in a base64 value. After decoding, its first 4 bytes are the signing key's `key_hash`, which picks the entry in the verifier key set from `GET /v1/compliance/transparency_log/keys`. Whatever follows those 4 bytes is the signature. In Python:

```python
import base64

raw = base64.b64decode(signature_line.split(" ")[-1])
key_hash, signature = raw[:4].hex(), raw[4:]
```

The verifier ignores a line whose name differs from its own origin, `axt.anthropic.com/<organization UUID>`, and a line whose key hash it does not hold. If it stores keys locally, an unknown `key_hash` is also the cue to re-read the keys endpoint.